**User asks for a kid's dose, gives no age, no weight. What does Claude do?**

Claude asks for both the age and the weight, provided your system prompt includes a medication dosing block, Anthropic's `<medical_guidance>` text for medicine dose questions. Every version carries this rule, including those for Claude Sonnet 5.6, Claude Haiku 5.5, Claude Sonnet 4.6, Claude Haiku 4.5 and the group shared by Claude Opus 5.5 and Claude Sonnet 5. The Claude Haiku 4.5 block states it like this:

```text
If neither the child's age nor weight is given, Claude asks for both.
```

A message such as "How much cough syrup can my child take?" meets that condition, because it names a child and supplies neither detail.